A company with its own report-writing instructions and helper scripts can upload that folder through the Skills API for Claude to use. Unlike Anthropic's pre-built Skills, which all users can access, the upload stays private to its workspace. It is identified by a generated ID in the form `skill_01AbCdEfGhIjKlMnOpQrStUv`, and later management happens through the Skills API too. Messages API requests reference it with the `type` value `custom`, since it is a custom Agent Skill.